A research dietitian reviewing a draft protocol needs to know where the rules on meals, coffee and exercise belong. In the NIH-FDA Phase 2/3 clinical trial protocol template, included in the clinical-trial-protocol skill of Anthropic's anthropics/healthcare repository, they go in Section 5.3 Lifestyle Considerations. There the writer describes any lifestyle or diet restrictions during any part of the study. The template's examples are food and drink restrictions, timing of meals relative to dosing, intake of caffeine, alcohol or tobacco, and limits on activity. Considerations for household contacts belong there too. If the trial imposes nothing of this kind, Section 5.3 is still kept and noted as not applicable, in line with the template's instruction to include every section in the same order.